**I assumed `skills/list` always returns every skill an MCP server has. One server gave me an empty list, so it has no skills, right?**

An empty result doesn't prove that. Under the Model Context Protocol (MCP) Skills Extension, SEP-2640 (created 2026-04-23), `skills/list` is the method that enumerates a server's Agent Skills, but completeness isn't guaranteed. A server whose skill catalog is large, generated, or otherwise unenumerable MAY return a partial listing or an empty one. Your client should therefore avoid reading the list as a full inventory. If you have a skill's URI, `skills/get` returns that skill's entry even when the listing omits it. SEP-2640 records the accepted design, and the current MCP specification is the authority on present behavior.